"Keep control flow in code, delegate intelligence to AI" is the guiding principle for listeners in the email-agent demo of anthropics/claude-agent-sdk-demos. Listeners are TypeScript files that respond to email events. Under this principle, complex logic such as control flow and email operations remains in the TypeScript code, while nuanced decisions such as categorization, sentiment and extraction are handed to Claude subagents.